**Q: I designed against one isolated domain, but the real protein is bigger and sits near a membrane with sugars on it. Does the binder-gauntlet write-up deal with any of that?**

Yes, in section 5, Native context. The dossier template in binder-gauntlet, from Anthropic's life-sciences GitHub repository, asks for three things there. First, it covers target features within or adjacent to each binder's footprint on the target: glycosylation sequons (sequence motifs where sugars can attach) or annotated sites, disulfides, and natural variants. Second, it gives the result of re-predicting the lead designs against the full extracellular region or full domain architecture. Third, it describes the binder's approach direction relative to the membrane or to neighbouring domains.